# How to retrieve one spend limit increase request with the Claude API

The Claude API has an endpoint named Get Spend Limit Increase Request that fetches a single spend limit increase request by its ID. It is one of the beta organization endpoints in the Claude API reference. These steps call it with curl.

**1. Have the ID ready.** The endpoint has exactly one path parameter, `spend_limit_increase_request_id`. It is a string, and it identifies the spend limit increase request that you want to read. Put it in a shell variable named `SPEND_LIMIT_INCREASE_REQUEST_ID`.

**2. Build the URL.** The method is `GET`, and the ID is the last segment of the path:

```
GET /v1/organizations/spend_limit_increase_requests/{spend_limit_increase_request_id}
```

**3. Add the headers.** Your API key goes in the `Authorization` header as a Bearer token. The `anthropic-version` header is an optional string, and Anthropic's example call sets it to `2026-10-21`.

**4. Send the call.** With your key in `ANTHROPIC_API_KEY`, run:

```bash
curl https://api.anthropic.com/v1/organizations/spend_limit_increase_requests/$SPEND_LIMIT_INCREASE_REQUEST_ID \
    -H 'anthropic-version: 2026-10-21' \
    -H "Authorization: Bearer $ANTHROPIC_API_KEY"
```

The `Authorization` header is in double quotes so that the shell expands the variable. The version header contains no variable, so single quotes work.

**5. Read the result.** The endpoint returns a `BetaSpendLimitIncreaseRequest` object as JSON. It describes the one request whose ID you placed in the path.